A support-team engineer has a live Deepgram connection open for Zoom calls, but nothing prints yet. He still has to push sound in, pull words out and close the link when the call ends.

The Deepgram example in the partner-built Zoom plugin's RTMS skill handles these three jobs with three handlers. Here `client` is the `@zoom/rtms` client and `connection` comes from `deepgram.listen.live(...)`:

```javascript
connection.on("Results", (data) => {
  const transcript = data.channel.alternatives[0].transcript;
  if (transcript) {
    console.log(`[Deepgram]: ${transcript}`);
  }
});

client.onAudioData((buffer, timestamp, metadata) => {
  connection.send(buffer);
});

client.onLeave(() => {
  connection.finish();
});
```

Each audio buffer from Zoom is forwarded with `connection.send(buffer)` inside `onAudioData`. Text comes back through the `"Results"` event, where the example reads the first alternative at `data.channel.alternatives[0].transcript` and logs it only when it is not empty. `connection.finish()` runs in `onLeave` to end the Deepgram connection.